The data engineer at a market research agency gets the same questions every week: which Zoom focus group recordings have been copied to S3, where did each one go, and is the Zoom copy still there? She needs a record that answers all three.

To track archived recordings, the Recording Download Pipeline example in the partner-built Zoom plugin (anthropics/knowledge-work-plugins repository) uses a function named `markAsArchived`. It upserts a database record, meaning that it inserts the record or updates an existing one. The record has four fields: `meeting_uuid` identifies the meeting, `s3_path` holds the location in S3, `archived_at` is set to the current date, and `deleted_from_zoom` starts as `false`. The example's cleanup function later reads `archived_at` and `deleted_from_zoom` to choose what to remove from Zoom.

```javascript
const db = require('./db');

async function markAsArchived(meetingUuid, s3Path) {
  await db.recordings.upsert({
    meeting_uuid: meetingUuid,
    s3_path: s3Path,
    archived_at: new Date(),
    deleted_from_zoom: false
  });
}
```